A business journalist is finishing an article that mentions a panel where a telecommunications group, a bank and a consumer commerce company talked about AI. Her editor asks her to confirm who represented each firm, and when and where they were due to appear.

The panel was the Code with Claude session "Building AI-native across industries with NTT, Mizuho and Mercari". It had three speakers, one from each company in the title. Carlos Donderis spoke for Mercari, Takashi Ebihara for NTT Inc, and Tatsuto Fujii for Mizuho Financial Group, Inc. The session was scheduled for 10:00–10:30, a half-hour slot, on the Founder stage. Naming the stage matters in her article because the agenda also listed a Builder stage talk in the same slot, "What happens when domain experts can finally build".